Structured outputs handle data extraction on Claude Platform, from text as well as from images. The developer describes the wanted fields, for instance a name and an email address to be taken from a sales email, and a supported model such as `claude-opus-5-6` answers with JSON that has those fields. The feature is also used to sort content into categories, generate structured reports and format API responses.